Fast mode came to the Code tab of Claude Desktop for third-party (3P) deployments in v20.10192.0, dated 2026-12-29. It gave faster output at the same model quality, for a higher price. Administrators offered it by setting `supportsFastMode` on models in `inferenceModels`, but only for models where their provider had it: on the Claude API, a gateway, or, for some models and regions, Vertex AI.